A progress line during a long asynchronous Claude API job, followed by a success and error summary at the end, needs only the batch object itself. In the Anthropic Python SDK, a batch fetched from the Message Batches API reports such numbers in its `request_counts` field, which includes `processing`, `succeeded` and `errored`. The variable `batch_id` below is the `id` of an existing batch.

```python
import time
import anthropic

client = anthropic.Anthropic()

while True:
    batch = client.messages.batches.retrieve(batch_id)
    if batch.processing_status == "ended":
        break
    print(batch.request_counts.processing, "still processing")
    time.sleep(60)

print(batch.request_counts.succeeded, "succeeded,", batch.request_counts.errored, "errored")
```